**The `status` field, not the wording, opens an async call**

`"status": "running"` on a call's first `tool_result` is what makes a custom tool call async on the Claude API, so that late results can follow. The text in `content` has no such effect. A first result without `status` counts as final whatever it says, and the call then accepts no late results.

```json
{
  "type": "tool_result",
  "tool_use_id": "toolu_01",
  "content": "Started job 12. The tests are still running.",
  "status": "running"
}
```

A request that contains a running result must also have the wait tool in `tools`.